# Planning questions: fitting the Claude apps gateway to your identity provider

Answer these about your identity provider (IdP) before writing the `oidc` and `session` blocks of the Claude apps gateway's `gateway.yaml`.

**Does the IdP issue refresh tokens?**
If it does, the CLI renews the gateway's bearer token silently before it expires, and the default `session.ttl_hours` of `1` is workable. If `offline_access` is unavailable, there are no refresh tokens and no silent renewal. Set `ttl_hours` to `8` or `12` so that developers are not sent to the browser login hourly.

**What matters more, fast deprovisioning or fewer IdP calls?**
`ttl_hours` is optional and sets the token lifetime. Lower values deprovision sooner, and higher values reduce round-trips to the IdP.

**What signs the tokens after sign-in?**
The required `session.jwt_secret` signs them with HS256. Supply 32 bytes of entropy or more, for example the output of `openssl rand -base64 32`. For rotation it accepts an array in place of a single string, where index 0 signs and all entries verify.

**Should IdP traffic use the forward proxy?**
With `HTTPS_PROXY` set, discovery, JWKS, token, and userinfo calls still go direct until you set `oidc.use_proxy: true`. They then `CONNECT` to the IP address the gateway checked, or to the hostname when connecting by hostname (v2.1.331 or later). Under proxy-only egress (v2.1.277 or later), where the gateway passes names unresolved, IdP hostnames go to the proxy unless `oidc.use_proxy: false` keeps an internal IdP direct. In either hostname mode the gateway skips its address check, so the proxy must enforce one.

**Is the IdP Amazon Cognito?**
When connecting by hostname, list AWS entries in `NO_PROXY` and `no_proxy` as full hostnames, because `.amazonaws.com` also matches Cognito.